During a pilot last quarter, the IT lead at an architecture firm attached Claude Desktop settings to ten employees' accounts on their Macs. Now the whole firm is getting the app through MDM (device management software), and those ten Macs would end up with both the old per-account settings and the new company-wide ones.

The arrangement to aim for is one Claude Desktop machine profile on each Mac, holding the complete configuration. A machine profile is installed for the whole computer, while a user profile is installed for a single account. For the pilot Macs that still have a user profile for the app, he works in this order: copy the keys that are still needed from the user profile into the machine profile, then remove the user profile. If some teams need different settings, he scopes different machine profiles to device groups.